**Syncing tool schemas that a backend may have edited**

Some backends regenerate their tool schemas during a session. A client on the Claude Messages API can send the current version in a system message without first checking what it sent before. An unchanged version has no effect, and an edited one supersedes the old from that message forward, as long as it remains the same type of tool. The same behavior covers retries and server tool version upgrades. It is part of the `inline-tools-2026-09-15` beta and works through a `tool_addition` block whose `tool_definition` keeps the existing name.